`rbac_group_id` is the path parameter of the Set RBAC Group Claude Code Managed Settings endpoint, `POST /v1/organizations/claude_code/managed_settings/rbac_groups/{rbac_group_id}`, in the beta Claude Code Managed Settings API for Claude Enterprise organizations. It is a string holding the RBAC Group's ID, which begins with the prefix `rbac_group_`, as in `rbac_group_012rppKaSVsmTo6NqRDXQXNF`. The value comes from the RBAC Groups API. One key can hold both `read:rbac_groups` and `write:claude_code_managed_settings`.